# Requirements brief for an AI security server that handles Inference hooks file frames

Audience: the engineer building the endpoint that returns allow or deny verdicts to Inference hooks, a Claude Enterprise feature. Scope: support for file checks, which are in beta.

**R1. Implement file-frame rules before launch.** Under the protocol, a server allows any frame type it doesn't recognize. An unmodified server normally approves every file, and no **Failure handling** setting changes that. **Check files** must stay off until these rules ship.

**R2. Answer prompts, even if files are your only concern.** **Test connection** sends just a test prompt, and after the circuit breaker trips, its recovery checks send just a prompt. If the server doesn't answer that prompt, the breaker remains tripped until an Owner turns **Enforce verdicts** back on.

**R3. Meet two separate deadlines.**

| Setting | Range | Default |
| --- | --- | --- |
| **Prompt verdict timeout (ms)** | 1 to 10,000 | 5,000 |
| **File verdict timeout (ms)** | 1 to 10,000 | 10,000 |

Each budget spans the whole exchange; for files that includes transmitting the frame. A late verdict is treated as an unreachable server. Report the lowest prompt timeout you can reliably meet. The connection test and recovery checks use the prompt timeout, which is why it can be edited while **Check prompts and tool calls** is off.

**R4. State whether you need file bytes.** **Send file content** adds the whole file to file frames, where the upload route can send it, possibly with parts the app doesn't display. Request it only if your rules need the bytes, and then either accept request bodies up to 64 MiB or ask for a lower **Largest file size (MB)** so frames fit.